**An unexplained rejection of a refresh token**

`auth.claude.com` can declare a customer's refresh token unusable without revealing the cause. Sending the customer straight to link again may be the wrong response. Their organization could be suspended, or the problem could be yours: if all customers were rejected at one moment, look for something like an archived workspace. So the app halts refreshes for the affected customer and rules out both possibilities first. The error that triggers this routine in Linked billing, a beta feature of Claude Platform OAuth, is `invalid_grant`.